**What does "qualified" ZDR mean here?**

*I saw that Claude's structured outputs are ZDR-eligible, but only "qualified". What's the qualification?*

ZDR stands for zero data retention. For structured outputs, the Claude Platform feature that makes Claude's response follow a JSON schema you send, the eligibility comes with two conditions. First, the JSON schema is cached, for up to 24 hours since it was last used. It is the only thing cached: your prompts and Claude's outputs are not stored. In an invoice extraction request, the invoice text in the prompt and the extracted values are not stored, while the schema describing the fields is cached. Second, restrictions apply to the models designated as Covered Models. The 24-hour window counts from the schema's last use, not its first.